A contractor limited a scan to one small authentication folder, and it finished with only one agent reading the code. She wants to know how much weight to give the result. In the Claude Security plugin for Claude Code, a small scope at medium effort can collapse to a proportionate single-researcher shape instead of the full component matrix. When that happens, `coverage.collapsed` is `"small-scope"`, and the report spec requires `CLAUDE-SECURITY-RESULTS.md` to say so and to give `coverage.scopeFiles`. The spec describes such a run as "a fast targeted pass, still panel-verified, not an exhaustive read." Any finding she sees has still been through the verification panel, but she should not take the scan as a thorough reading of every path in that folder.